A QA lead cloned Anthropic's Long-Horizon Coding Agent Demo expecting to read the tests for the app it builds, and found only smoke tests. She wonders where the rest went.

The archived re:Invent 2025 repository anthropics/riv2025-long-horizon-coding-agent-demo holds the harness, meaning the system that runs the agent. The generated app, Canopy, is the code that the agent writes. ONBOARDING.md describes three layers of testing:

1. Harness-level end-to-end Playwright smoke tests, kept in `e2e-tests/`.
2. Tests of the generated app, which the agent writes itself as part of building it.
3. CDK infrastructure tests, also generated by the agent.

The agent writes its tests into the generated app on the `agent-runtime` branch, and they are not committed to the harness repository. That is why her checkout shows only the first layer. To review the agent's tests, she looks at `agent-runtime` after a run.